**`ThinkingConfig`**

`ThinkingConfig` controls Claude's thinking (reasoning) behavior in the TypeScript Agent SDK and takes precedence over the deprecated `maxThinkingTokens`. It has three forms. `adaptive` lets the model determine when and how much to reason, on Opus 4.6 and later. `enabled` uses a fixed thinking token budget, with an optional `budgetTokens`. `disabled` turns thinking off, but only where the model and provider allow it. The first two forms also accept an optional `display`.

```typescript
type ThinkingDisplay = "summarized" | "omitted";

type ThinkingConfig =
 | { type: "adaptive"; display?: ThinkingDisplay }
 | { type: "enabled"; budgetTokens?: number; display?: ThinkingDisplay }
 | { type: "disabled" };
```